**Q: I want fast mode for Claude Opus 5.5 on Claude Models on Google Cloud (Anthropic managed). I assume I send the `fast-mode-2026-02-01` beta flag?**

Leave that flag out. On this platform, Claude Opus 5.5 gets fast mode from a plain Messages request with the `speed` field set, and no `fast-mode-2026-02-01` beta flag. Add this field to the request:

```json
{ "speed": "fast" }
```

Claude Fable 5.2 and Claude Mythos 5.2 also have fast mode on Claude Models on Google Cloud (Anthropic managed), in Messages API requests. Managed Agents is narrower: there, Claude Opus 5.5 is the only model with fast mode on this platform. If your workload runs as a Managed Agent and needs fast mode, choose Claude Opus 5.5 over Claude Fable 5.2 or Claude Mythos 5.2.